# Standard and beta requests side by side in the Claude API Rust SDK

The `anthropic` crate offers two routes to the Messages API. `client.messages()` takes the types in `anthropic::types::messages`, and `client.beta().messages()` takes those in `anthropic::types::beta::messages`.

## A standard call with its errors handled

```rust
use anthropic::{ApiErrorKind, CallError};

match client.messages().create(params).await {
    Ok(message) => println!("{}", message.text()),
    Err(CallError::Api(error)) if error.kind() == ApiErrorKind::RateLimit => {
        eprintln!("Rate limited: {error}");
    }
    Err(CallError::Timeout(error)) => eprintln!("Timed out: {error}"),
    Err(error) => return Err(error.into()),
}
```

Rate limits and timeouts are reported on the spot, a successful reply is printed, and the final arm propagates any other error.

## A beta call: compaction

```rust
use anthropic::types::beta::messages::{
    BetaCompact20260112Edit, BetaContextManagementConfig, BetaMessageParam, MessageCreateParams,
};

let params = MessageCreateParams::new("claude-opus-5-6", [BetaMessageParam::user("Hello")], 16000)
    .add_beta("compact-2026-01-12")
    .context_management(BetaContextManagementConfig::new().add_edit(BetaCompact20260112Edit::new()));
let message = client.beta().messages().create(&params).await?;
```

Compaction is a beta context management edit, and converting a standard request to use it involves these changes:

1. `client.messages()` becomes `client.beta().messages()`.
2. `MessageParam::user` becomes `BetaMessageParam::user`.
3. `MessageCreateParams` keeps its name, but its import moves from `types::messages` to `types::beta::messages`.
4. The `BetaCompact20260112Edit` goes into a `BetaContextManagementConfig`, passed to `.context_management(...)`.
5. The header `compact-2026-01-12` is requested explicitly with `.add_beta(...)`.

Steps 4 and 5 are both required. The SDK doesn't derive the beta header from the context management field.